A small app publisher discovers that he shipped a modified video tool without following its license, and he stops at once. He wants to know whether he can get his rights back. The tool is under the GNU General Public License v3.0, which THIRD_PARTY_NOTICES.md in the anthropics/skills repository reproduces for FFmpeg 7.0.2.

Section 8 (Termination) makes void any attempt to propagate or modify a covered work except as the License expressly provides. Such an attempt automatically terminates his rights, including any patent licenses granted under the third paragraph of section 11. If he ceases all violation, his license from a particular copyright holder is reinstated provisionally, unless and until that holder explicitly and finally terminates it. Reinstatement is permanent if the holder fails to notify him of the violation by some reasonable means prior to 60 days after the cessation.